**Q: The Claude Managed Agents session ran fine and the agent claims it made a chart. I'm not inside the sandbox, so how does my backend find out what was produced?**

A session's artifacts land in `/mnt/session/outputs/`. Your backend gets the list by requesting a file listing that is scoped to the session. In JavaScript-style notation, the call has this shape:

```
files.list({scope_id: session.id, ...})
```

Here `session` is the session you created for the run, and `scope_id` takes its ID, which limits the listing to that session. The `...` stands for any other arguments you pass. Keep the two pieces straight: `/mnt/session/outputs/` is the directory where artifacts such as the chart end up, and `files.list` is how code retrieves the list.